**Recovering from `API error: <status> ... · model not changed`**

The message `API error: <status> ... · model not changed` tells you that the API refused Claude Code's request to verify a model during a switch. It includes the server's explanation, and the fix is to act on what that explanation says. For a rate limit or a 5xx status, wait and then pick the model again. Some refusals have separate wording, among them "Model not found" and "Model is restricted by your organization's settings".